Dana maintains a TypeScript design system and keeps typing "run the typecheck first" whenever Claude Code announces it has finished. She wants Claude unable to wrap up while type errors remain.

A `Stop` hook does this. It is a script that Claude Code runs whenever Claude tries to end its turn. She adds it to `.claude/settings.json`:

```json
{
  "hooks": {
    "Stop": [
      {
        "hooks": [
          { "type": "command", "command": "pnpm tsc --noEmit 1>&2 || exit 2" }
        ]
      }
    ]
  }
}
```

Exit code 2 blocks the stop. Whatever the command prints to stderr goes back to Claude as the reason it can't finish yet, so `1>&2` redirects the compiler output there. To test it, Dana introduces a type error and asks Claude a question: Claude receives the errors and keeps going until `tsc` passes. One limit applies: after eight blocked stops in a row with no tool call between them, Claude Code overrides the next block.